An IT administrator at a marketing firm is writing an internal guide and wants the exact tool names Claude uses to look up meeting content once the team connects its call recordings.

The Fireflies connector for Claude lists these tools for reading and finding meeting content:

```
fireflies_get_transcript
fireflies_get_transcripts
fireflies_get_summary
fireflies_get_active_meetings
fireflies_get_analytics
fireflies_get_soundbites
fireflies_search
fireflies_fetch
```

The names line up with what the connector gives Claude: full transcripts with speakers and timestamps, AI summaries, meetings still in progress, meeting analytics and soundbites, plus search by keyword, person, date or channel. The administrator should note that `fireflies_get_transcript` (singular) and `fireflies_get_transcripts` (plural) are two separate tools. The guide should also mention that some of the connector's tools depend on the user's Fireflies plan.